Grace maintains the nightly backup jobs for an engineering firm's Windows PCs. After the firm updated a long-outdated Claude app, the job that copies `%APPDATA%\Claude-3p\` began reporting a missing folder.

Claude Desktop versions earlier than 1.5186.0 stored the third-party (3P) application data under `%APPDATA%\Claude-3p\` on Windows. On first launch after an update from one of those versions, the app moves the existing directory to `%LOCALAPPDATA%` automatically. There is one exception: the move doesn't happen if `%LOCALAPPDATA%\Claude-3p\` already exists.

```
Old: %APPDATA%\Claude-3p\
New: %LOCALAPPDATA%\Claude-3p\
```

Grace needs to point her backup job at the new path, and to update any other external tooling or endpoint policies that reference `%APPDATA%\Claude-3p\`. On PCs where the new directory existed before the update, she should check the old location, since the app didn't move it.